To set up Vertex AI and send a request to Claude, and then to learn about multi-turn conversations, system prompts and temperature, a learner starts at the beginning of Claude Academy's "Claude on Google Cloud" course. Streaming responses, controlling model output and working with structured data are taught in the same place. All of these lessons make up the module named "Accessing Claude with the API".